The cold-start-interview skill in the commercial-legal plugin (anthropics/claude-for-legal) has a set way of requesting uploads and seed documents, such as the signed agreements read during setup. Claude is told to offer three options: paste the contents, share a file path, or say "skip for now." It must then actually wait for the reply. If the user skips, the item is flagged as a gap in the practice profile, the configuration file that the interview writes, so that the user can fill it later.